L'Oréal's conversational analytics system is a multi-agent system in which Claude serves as the main orchestrator of 15+ specialized agents. Together these agents turn employees' natural language questions into data insights and visualizations. As the Claude case study on L'Oréal describes the design, Claude determines which specialized agents to engage based on the user's question, coordinates their work, and synthesizes the results into clear answers with supporting data visualizations.